**Q: Our project runs for months and people keep rotating off. We end up re-arguing old decisions. Anything in Claude Tag for this?**

Give Claude a standing responsibility for continuity through change. In Claude Tag, a standing responsibility is a job Claude carries in a channel on its own initiative, and continuity is the shape meant for work that lasts months while the team turns over. Claude keeps track of what was decided and the reasons behind it. When someone asks "where did we land on this," it answers. It also points out when a new proposal contradicts a call the team made earlier, which is the situation you're describing.